If a batch ends and a request for, say, 200,000 output tokens turns out to have failed although the `output-300k-2026-03-24` beta header was sent, look at which model it named. On the Message Batches API, two models fail any request above 128,000 output tokens regardless of that extended output header, and the error might stay hidden until the batch has ended. Those two models are Claude Sonnet 5.6 and Claude Opus 5.6.